# Troubleshooting: failed, slow or heavy runs in the Claude Agent SDK for TypeScript

**The error says only "process exited with code 1".** Check the installed version. Release 0.2.75 changed what happens when the Claude Code subprocess returns an error result: the SDK began surfacing the actual error text in place of that generic line.

**The output ended and the cause is unclear.** Read `stop_reason` on the result. Version 0.2.31 added the field to both `SDKResultSuccess` and `SDKResultError` to indicate why the model stopped generating.

**The run seems to stall between messages.** The SDK may be retrying a transient API error. Version 0.2.77 added `api_retry` system messages for these retries, and they expose the attempt count, the max retries, the delay and the error status.

**Memory climbs while a shell command prints a lot of output.** Version 0.2.45 improved memory usage for such commands, so that RSS (the process's resident memory) no longer grew unboundedly with the size of the command's output. That release also added support for Claude Sonnet 4.6.

**An MCP server's tools are unavailable.** Inspect the server's `McpServerStatus`. Version 0.2.21 added `config`, `scope` and `tools` fields to it, along with a `disabled` status. The same version added `reconnectMcpServer()` and `toggleMcpServer()` for managing MCP server connections.

**None of the above explains it.** Collect debug logs. The `debug` and `debugFile` options, added in 0.2.30, give programmatic control of debug logging.